Scores collected while selecting a model, a prompt and an effort level for a Claude app overstate the combined win, because each choice was made on the data that picked it. A reportable figure needs a fresh run of the complete configuration, with effort re-sampled near the chosen level at n>=3 and held-out cases used where they exist. Quality band, cost margin and mechanism, the three adoption gates, are fixed ahead of that run. It is called the joint confirm.